The `group_by[]` parameter of `GET /v1/organizations/analytics/usage`, in Claude Platform's Usage and Cost Analytics API, sets the dimension along which token counts are split. `model` is the usual choice for a token profile, and other dimensions include `api_key_id`, `workspace_id`, `service_tier` and `context_window`.

```
GET /v1/organizations/analytics/usage
  group_by[]=workspace_id
```

A Claude Enterprise organization cannot split by API key, workspace or service tier.